Step 4b of the portfolio-rebalance-review skill in Claude for Financial Advisors, the current-against-proposed performance comparison, is neither offered nor run in three cases. The first is when the Step 2b analytics didn't run, unless the advisor has since agreed to the portfolio save, which runs Step 2b first. The second is when the advisor asked for analysis only. The third is when Step 4, rebalance prep, produced no changes worth comparing, as with a household that is in band across every sleeve.